To show how a share price responds to the discount rate and long-run growth, each grid cell sums the present values of free cash flows at one WACC (weighted average cost of capital), adds terminal value at that WACC and one growth rate, subtracts net debt and divides by shares. The WACC is read from the row header and the growth rate from the column header:

```
=([SUM of PV FCFs using $A88 as discount rate] + [Terminal Value using B$87 as growth rate and $A88 as WACC] - [Net Debt]) / [Shares]
```

This example structure defines the WACC vs terminal growth table in the dcf-model skill of Anthropic's anthropics/financial-services GitHub repository.